A property-management firm runs a tenant assistant on Claude Opus 5.6 through a platform other than the Claude API or Claude Models on Google Cloud (Anthropic managed). Ongoing chats sometimes fail with a 400 after the maintenance vendor updates the tools on its remote server.

The assistant uses the MCP connector (beta), which lets Claude call tools on a remote MCP server. Claude Opus 5.6 counts a change to that server's tools as a history edit. The beta that pins the tool list, `mcp-client-2026-09-15`, is on the Claude API and Claude Models on Google Cloud (Anthropic managed), so this firm needs the alternative.

On other platforms, the developer sets `thinking.block_binding.prefix_mismatch_behavior: "drop_block"`. The setting comes with beta `thinking-binding-controls-2026-08-01`, where the platform offers it, and it drops the thinking blocks affected by the change to the server's tools.